Picture a price-checking agent in Claude Managed Agents (beta) with both web tools at `enabled: true`, running in an environment created with `networking: { type: "limited", allow_package_managers: true, allow_mcp_servers: true }`. Its searches and fetches come back empty, because this mode lets `web_search` and `web_fetch` reach only explicitly named hosts and none were named. Listing the sites the job reads solves it, at the cost of opening those same hosts to the sandbox too. The list that takes them is `allowed_hosts`.